The certificate options for MCP tunnels in Claude Enterprise number three, and what separates them is the work left to the tunnel stack's setup component:

- **Setup token:** the component creates and adds the certificate authority (CA), and it issues and renews the server certificate.
- **Your own CA:** you create the CA and an Owner adds it, while the component handles the server certificate.
- **Your own server certificate:** you create the CA, an Owner adds it, and you issue and renew the server certificate.